A server-side Zoom integration needs one root address to which it adds paths such as `/users/HOST_USER_ID/meetings`. When no regional host has been chosen, the global default applies. The partner-built Zoom plugin for Claude, kept in the GitHub repository anthropics/knowledge-work-plugins, gives that address in its `build-zoom-rest-api-app` reference skill as the Zoom REST API's base URL:

```
https://api.zoom.us/v2
```